**Where do I pass the screen width and height for computer use on Claude Opus 5.6? I can't figure out which beta header goes with it either.**

Neither goes in the request. On the Claude API, the `computer_toolset_20260801` entry takes no `name` and no display dimensions, and you remove the earlier version's beta header, such as `computer-use-2025-11-24`. In Python:

```python
client.messages.create(
    model="claude-opus-5-6",
    max_tokens=4096,
    tools=[{"type": "computer_toolset_20260801"}],
    messages=[{"role": "user", "content": "Open the display settings."}],
)
```

On a model such as Claude Opus 5, the equivalent was a `client.beta.messages.create` call whose `computer_20251124` tool carried `name`, `display_width_px` and `display_height_px`. The call above replaces it, and Claude Opus 5.6 rejects the older tool with a 400 error.